**Q: PHP app, Claude on Microsoft Foundry. Can `RefusalFallbackMiddleware` cover me?**

A: No, you'll have to write the retry yourself. The client-side refusal fallback middleware (beta), which resends a refused request to a backup model, handles only Create a Message calls made through the SDK's beta namespace. Streaming and non-streaming calls both qualify, and anything else passes through untouched. The PHP client for Microsoft Foundry has no beta namespace, so there's no call there that the middleware can handle. The same gap applies to the PHP client for Amazon Bedrock (`bedrock-mantle`). With either client, check for `stop_reason: "refusal"` in your own code and send the follow-up request by hand.